**Making Claude Code's Default choice obey the model allowlist**

Suppose an organization wants Sonnet and Haiku to be the limit even for members who pick Default in `/model`. The admin writes an allowlist with at least one entry in managed settings and adds the key that applies it to Default, `enforceAvailableModels`, set to `true`:

```json
{
  "availableModels": ["sonnet", "haiku"],
  "enforceAvailableModels": true
}
```

The pair goes out together, in whichever delivered managed source ranks highest. These steps do not cover sessions on the Claude apps gateway, which have their own procedure for starting on a model the policy allows.